Debugging an issue in production requires context about what is happening there, such as which errors occurred and what the logs recorded. A Claude marketplace plugin addresses this need by letting an AI assistant investigate production errors, run log queries, and manage alarms and dashboards. That plugin is Honeybadger, and its marketplace listing identifies it as the official MCP server from Honeybadger, intended to supply the assistant with production context for debugging.